End-to-end portfolio analysis for a limited partner (LP) investor brings several tasks together: preparing for meetings with fund managers (GPs), scanning look-through exposure, pacing commitments and forecasting cashflows. Within the Chronograph LP plugin in the Claude marketplace, a single orchestrator covers all four, working from permissioned Chronograph data. That orchestrator is called `chronograph-lp-analyst`.